A maintainer of an open-source charting library notices that Claude's GitHub automation is misbehaving on her pull requests, and she wants to report it in a form the developers can act on. The tool is Claude Code Action, a general-purpose Claude Code action for GitHub PRs and issues, and its repository, anthropics/claude-code-action, supplies an issue template for this at `.github/ISSUE_TEMPLATE/bug_report.md`. The template is named "Bug report", its stated purpose is "Create a report to help us improve", and it applies the label `bug`:

```yaml
name: Bug report
about: Create a report to help us improve
title: ""
labels: bug
assignees: ""
```

She writes a clear, concise description of the bug, lists numbered steps to reproduce it, and states the behavior she expected. Screenshots go in if applicable, to help explain the problem. Anything else relevant belongs under "Additional context".